**`ANTHROPIC_BEDROCK_SERVICE_TIER` and background sessions**

`ANTHROPIC_BEDROCK_SERVICE_TIER` chooses the Amazon Bedrock service tier (`default`, `flex`, or `priority`) for Claude Code's Invoke API requests. To cover background sessions that you start from a terminal, put it in the `env` block of your settings. An exported value reaches those sessions only when the shell that started the supervisor exported it.

```json
{
  "env": {
    "ANTHROPIC_BEDROCK_SERVICE_TIER": "priority"
  }
}
```